**My manager believes more thinking always wins, so our graph-reading job on Claude Sonnet 5.5 runs at `max` with no tools. Is there evidence either way?**

There is, and for charts it favors tools. In testing, Claude Sonnet 5.5 at `high` effort with image tools read charts more accurately than it did at `max` effort without them, and the `high` setup cost a fraction as much. Effort is the main control for how much the model thinks, and raising it does less for chart reading than letting the model crop, zoom, or run code on the image.

Try `high` plus a tool. That comparison covers charts. Technical drawings benefit from tools only at `high` and above, and most at `xhigh` and `max`.